A public librarian is hosting an evening talk on AI assistants. Patrons keep asking her why Claude sometimes states false things so convincingly and whether anyone is working on the problem. So far her notes consist of second-hand summaries, and she would prefer material from the company itself.

Anthropic recommends its research page, https://www.anthropic.com/research, for people who want to learn more. The page covers how Anthropic's technology works and its research on developing safer, steerable, and more reliable models. That matches her patrons' questions, since the false statements they describe are known as hallucinations: incorrect or misleading responses that Claude can occasionally produce, a byproduct of some current limitations of frontier Generative AI models. She can read the page while preparing her talk and print the address on her handout for attendees who want to explore further.